Company fit, a 0–25 dimension in the HubSpot scoring model of the lead-triage skill (Anthropic's Small Business plugin), awards points by how a lead's company compares with the ideal customer profile, or ICP:

| Match | Points |
|---|---|
| Industry + size both match ICP | 25 |
| Size matches, industry unknown | 15 |
| Industry matches, size unknown | 12 |
| Neither matches or both unknown | 5 |

A lead reaches the full 25 only when industry and size match together.